A research assistant at a trade association has 500 article summaries in a pandas DataFrame, each with an embedding (a list of numbers representing the text). He has written a loop that saves the rows to MongoDB one at a time so that a Claude chatbot can later draw on them.

A batch operation replaces the loop. The March 2024 Claude Cookbook tutorial on building a retrieval-augmented generation (RAG) system with Claude and MongoDB ingests its data in two lines of Python:

```python
combined_df_json = combined_df.to_dict(orient="records")
collection.insert_many(combined_df_json)
```

The first line converts the DataFrame `combined_df` into dictionaries. The second uses PyMongo's `insert_many` to load them into the collection in one batch. In the tutorial, this happens after connecting to the database and clearing out existing records, so he should follow the same order if he wants a fresh collection.